`uv run evals --agent before` is the baseline command in Anthropic's StockPilot workshop from Code with Claude 2026. It runs all 12 eval tasks against the original inventory agent, locally on the raw Messages API, takes about 9 minutes and needs no deploy. The workshop tells participants to expect a score near 71%, with task F1 failing on wall budget, F2 failing with "confidence stated qualitatively", F3 marked PASS-SLOW and R2 usually failing.

```bash
uv run evals --agent before
```